**Where the model and the version go in a cURL call to Claude on Bedrock**

When you write a cURL request to Claude on Amazon Bedrock by hand, the API version, the token limit and the conversation travel in the JSON body, while the choice of model travels in the URL. The body fields are named `anthropic_version`, `max_tokens` and `messages`:

```json
{"anthropic_version": "bedrock-2023-05-31", "max_tokens": 1024, "messages": [{"role": "user", "content": "Hello, world"}]}
```

The model ID, for example `global.anthropic.claude-opus-5-6` for Claude Opus 5.6, fills the placeholder in the `bedrock-runtime` path `/model/{model-id}/invoke`.